An unmarked user profile is what a platform uses for an end customer who isn't eligible for Enterprise Frontier Safeguards (EFS), or who gets neither EFS nor zero data retention (ZDR) from it. The platform creates the profile if none exists and leaves it without the eligibility mark. The customer's requests carry the profile's ID and go through the workspace without EFS. One warning applies: with Access Transparency on for that workspace or the whole organization, Anthropic can refuse the requests because the profile isn't approved. Ask the Anthropic account team how to serve these customers before sending anything.